**We have one big Terraform directory for all our AWS infra. Can I just drop the EFS storage `.tf` file in there and apply?**

Give it an empty folder instead. Terraform loads every `.tf` file it finds in a folder, so your other files would be pulled in alongside the customer-owned storage file for Enterprise Frontier Safeguards (EFS, in beta), which builds the Amazon S3 bucket for your Sealed Safety Data.

Check your versions too. The file requires Terraform 1.5 or later, with version 5 or 6 of the AWS provider. Before applying anything, confirm that your credentials point at the AWS account meant for the bucket:

```bash
aws sts get-caller-identity
```